**Q: I'm new to administering Claude for our team. What are the actual clicks to add a skill for the whole company, and what file do I need?**

As an owner on a Claude Team or Enterprise plan, with **Cloud code execution and file creation** and **Skills** both on in the "Policy" tab:

1. Open Organization settings > Plugins & skills.
2. Click "Add" in the upper right corner.
3. Pick "Upload a skill" or "Create a skill."
4. For an upload, select a .zip file containing the skill. The archive must include a SKILL.md file.
5. To create one instead, type the skill's name and description in the modal and click "Create."

Either way, the skill is provisioned to every user in your organization immediately.